When all 12 of 12 scenarios report "diverge", the checker is usually at fault rather than the port, so it should be debugged before its verdicts are trusted. The Claude Code Migration Kit put that advice in its README after a toml port from Python to TypeScript, where the first two bugs found were in the checker: JSON.stringify quietly turned NaN and -Infinity into null, and the comparator tripped on whitespace differences. The checker in question was the Step 6 parity referee of Run 1.